**Worked example: two requests about one long document with Claude prompt caching (Python)**

A user wants a summary of a long document and then a refined version. Prompt caching suits this exchange: Claude saves the computational work done on messages for reuse, and requests that use the saved work are both cheaper and quicker.

**Request 1.** The document goes in a user message with a cache breakpoint, the `cache_control` field marking where the cached content ends. A plain string such as `"content": "Hi there!"` cannot carry that field, so the message uses the longhand list of blocks. The variable `long_prompt` holds the document and the instruction to summarize it, and it is assumed long enough to meet the model's caching minimum.

```python
user_message = {
  "role": "user",
  "content": [
    {
      "type": "text",
      "text": long_prompt,
      "cache_control": {"type": "ephemeral"}
    }
  ]
}
```

Nothing is stored yet, so Claude processes the prompt and writes that work to the cache.

**Request 2.** The application resends the same first message unchanged, followed by Claude's summary as an assistant message and a new user message beginning "Focus the summary on". Claude reads the work for the first message from the cache and skips reprocessing it.

**Extending the cached stretch.** The new user message can have a breakpoint as well, provided it is also written in longhand. Breakpoints span messages, and assistant messages can be cached just as user messages can. A marker on the "Focus the summary on" block covers the original document, Claude's summary and the new instruction, which makes all three available to a later request that repeats them exactly.